**A piped install that fails on managed laptops**

A desktop support technician provisions laptops with a script that runs the Claude Code install from a pipe. It works until the company adds this policy, after which it fails with `Raw mode is not supported`:

```json
{
  "forceRemoteSettingsRefresh": true
}
```

Normally `claude install` and `claude update` don't show the security approval dialog for server-managed settings (Claude for Teams and Enterprise central configuration). They run with the last-approved settings, and the dialog waits for the next interactive session. Before v2.1.246, Claude Code tried to show it during these commands too.

The exception is when Claude Code waits for the settings fetch at startup, as with `forceRemoteSettingsRefresh` set or on a Claude apps gateway deployment. The dialog then appears during the command, and an install run from a pipe fails.